**Is there a Claude plugin for managing newsletters I run on tinysend, and who built it?**

Yes. The Claude marketplace lists a plugin called Tinysend, and its maker is given as system operator. The listing describes its purpose in one line: "Write, send and follow your tinysend newsletters." In practice that covers three kinds of work on newsletters hosted with the tinysend service: drafting them, sending them out, and keeping track of how they did afterward. The plugin's marketplace page is at claude.com/marketplace/plugins/tinysend, and it has an Add to Claude button for bringing the plugin into Claude.